Spreadsheets of old test scores already sit in the repository of a sports-recap generator built on Claude. Each row has a game and a grade, but the recap text was pasted in from a later rerun and token counts were never saved. The developer wonders whether to keep this arrangement.

A Claude app's eval can keep an existing results layout on one condition: each case carries the full transcript, `usage`, cost and grade from the same model call. These spreadsheets fail that test, so they need fixing or a fresh start. When starting fresh, the default output directory is `.claude/hillclimb/<flow>/baseline/`, where `<flow>` names the flow being measured. A hillclimb loop, run later to try improved variants, adds siblings under the same parent:

```
.claude/hillclimb/recap/baseline/
.claude/hillclimb/recap/v1/
.claude/hillclimb/recap/v2/
```